**Switching Claude Code to Opus 5.5 doesn't stop storage on its own**

Someone who needs zero data retention on Google Cloud's Agent Platform, formerly Vertex AI, might assume that changing the Claude Code model from Claude Opus 5.6 to Claude Opus 5.5 finishes the job. It doesn't, because Opus 5.5 requests can still be stored depending on how the project is configured for that model. Storage remains possible as long as one of two project settings is on for Opus 5.5: data sharing, or the setting named **Enable advanced AI capabilities**.